**Q: When I ask Claude Code for a TRES Finance ledger link, does anything check the URL before I get it, or is that on me?**

The tres-ledger-link skill, from the TRES Finance plugin for Claude Code, tells Claude to validate first. Its Step 4 is a 10-point checklist that Claude is to walk each generated URL through, fixing any rule that fails before handing the link over. One check is that the path is exactly `/ledger`, with no tab suffix and no `?id=...`. Another is that spaces are URL-encoded, so `Custom date` becomes `Custom%20date`. The last point confirms that only the filters you asked for are included. Other points cover date pairing, comma-joined values and the letter case of IDs.